**Ruby SDK: is it `display` or `display_`?**

*I've seen both spellings for Claude's thinking option and assumed one was a typo.*

Both are correct, and the right one depends on how you build the `thinking` field of your Claude Messages API request. If you pass a plain Ruby hash, the key is `display:`, matching the API's own field name:

```ruby
thinking = { type: "adaptive", display: "summarized" }
```

If you use the typed Ruby class instead, the field is spelled `display_`, with a trailing underscore.

Either spelling refers to the same setting, which picks the text that thinking blocks hold. When you convert code from a hash to the typed class, or back again, rename the field as part of the change.